A Claude usage bundle balance appears in your usage dashboard after purchase. It draws down as you use Claude beyond your plan's included limits, so activity that stays within those limits leaves it untouched. The balance represents usage credits bought in advance at a discount, an option offered on the Pro, Max, Ultra, and Team plans.